**Next steps in "Claude for the legal industry"**

"Claude for the legal industry," a guide from Anthropic, offers two routes in its "Getting started" chapter for readers who want to explore how Claude fits their firm or legal department. One is to visit Anthropic's legal solutions page. The other is to contact the reader's Anthropic account team, which the guide says can be reached at sales@anthropic.com.